The RingCentral plugin for Claude comes with named skills, each covering one job in RingCentral phone or Team Chat. Its marketplace listing includes these six: `call-followup-email`, `call-recap`, `colleague-lookup`, `communications-brief`, `fax-inbox` and `manage-adaptive-cards`. In that order, they draft a follow-up email after a call, recap a call, look up a colleague, produce a communications brief, present recent faxes and manage Team Chat Adaptive Cards.